After moving to a Microsoft Foundry deployment hosted on Azure, a construction scheduling tool stopped getting its timeline charts. The remote server still draws them, the request is unchanged, and a short text note appears where each chart used to be.

Retrying won't help. The MCP connector, the Messages API beta that calls remote Model Context Protocol (MCP) servers, always leaves tool images out in four cases:

- The request doesn't send the `mcp-client-2026-11-21` beta header.
- The tool reports an error.
- The model is Claude Mythos Preview or a Claude 4.7 or earlier model.
- The Microsoft Foundry deployment is hosted on Azure.

This team hit the fourth. To get charts, it needs a setup outside all four cases, for example `claude-opus-5-6` on the Claude API with that header. The API can still omit images for other reasons, so code should check each block's `type`.